A KMS audit log, kept by the cloud key management service of an organization that uses customer-managed encryption keys (CMEK), records Anthropic's use of the organization's key. Depending on the cloud, that log is CloudTrail, Cloud Audit Logs, or Azure Monitor. It serves as independent confirmation of key usage patterns. It does not list each human read of content by Anthropic personnel; the Access Transparency feed in the Compliance API is the record for that.